Coding speed is only part of what Claude has changed at etoro, in the view of the company's chief executive. He says the change goes beyond "how quickly we write code" and extends to how quickly etoro can "learn, build and turn an idea into something real for our users." The speaker is Yoni Assia, etoro's founder and CEO, who regards the 2026 rebuild as a beginning, according to Anthropic's customer case study on the trading and investing platform.